A developer working through an agent workshop sees that the inventory agent has to send several kinds of message and wants to know where their wording is defined. The file to open is the notify-templates skill, at `agent-decomposition/.claude/skills/notify-templates/SKILL.md` in the anthropics/cwc-workshops GitHub repository. It belongs to StockPilot, the workshop titled "Compose multi-agent systems with Skills and MCP" (Code with Claude 2026, Workshop W5), in which participants decompose an inventory-management agent for an outdoor-gear retailer.

The skill supplies fixed-format templates for three message types: Slack alerts, supplier emails and escalations. Its description names the triggers for loading it:

```
name: notify-templates
description: Fixed-format templates for Slack alerts, supplier emails, and escalations. Load this whenever the task is "notify", "alert", "email", or "tell ops".
```

The workshop's README marks these as workshop materials that are not maintained and not accepting contributions.